Reads of a Claude Design project's content are no longer logged in the Compliance API activity feed, so `GET /v1/compliance/activities` cannot tell you who reads a project today. Older entries can still turn up: they cover reads that happened during the period when such events were captured, and each one lists the person or agent who read the content as its actor. Those leftover entries have the type `design_project_viewed`, which is now retired.